Which JSON lets a build pipeline add, inspect, update and archive workspaces on Claude Platform on AWS while granting it no way to run inference? The IAM policy below does so, and it is known as the provisioning-automation pattern:

```json
{
  "Version": "2012-10-17",
  "Statement": [
    {
      "Effect": "Allow",
      "Action": [
        "aws-external-anthropic:CreateWorkspace",
        "aws-external-anthropic:GetWorkspace",
        "aws-external-anthropic:ListWorkspaces",
        "aws-external-anthropic:UpdateWorkspace",
        "aws-external-anthropic:ArchiveWorkspace"
      ],
      "Resource": "*"
    }
  ]
}
```

Keep `"Resource": "*"` as written. A workspace ARN has no effect on the create and list actions, which are account-scoped.